**I wrote `description: Handles PDFs` for my Agent Skill. It's only a label for humans, so short is fine, right?**

The `description` is more than a label. Claude matches each request against it when deciding whether to trigger the Skill, so it must state two things: what the Skill does and when to use it. "Handles PDFs" barely covers the first and omits the second.

A complete description looks like this:

```yaml
description: Extract text and tables from PDF files, fill forms, merge documents. Use when working with PDF files or when the user mentions PDFs, forms, or document extraction.
```

The first sentence lists the Skill's functions, and the sentence starting with "Use when" names the situations that call for it.